# Code review: a team launch script for Claude Code

The author wants Claude Code to keep a task list in local sessions where the task-tracking tools are off by default. The submitted script:

```bash
export CLAUDE_CODE_ENABLE_TASKS=0
claude --tools TaskCreate
```

**Comment on line 1.** This variable selects a different tool. Claude Code's task tracking consists of four Task tools (`TaskCreate`, `TaskGet`, `TaskUpdate`, and `TaskList`) and `TodoWrite`. Setting `CLAUDE_CODE_ENABLE_TASKS=0` makes `TodoWrite` replace the four Task tools, which conflicts with line 2 asking for `TaskCreate`. The variable for opting in is `CLAUDE_CODE_ENABLE_TODO_TOOLS=1`, exported before Claude Code starts.

**Comment on line 2.** Listing the tools in `--tools` is a valid way to opt in, but that flag limits the session's built-in tools to those it names. As written, tools such as `Read`, `Edit`, and `Bash` are left out. Either list them next to the task tools you want, or switch to `--allowedTools`, where naming a single task-tracking tool is enough.

**Suggested replacement.** Either line does the job alone:

```bash
CLAUDE_CODE_ENABLE_TODO_TOOLS=1 claude
```

```bash
claude --allowedTools TaskCreate
```

**Porting note.** If this setup moves to the Agent SDK, the `allowedTools` and `tools` options match the two flags, so the same caution applies to `tools`.

**Reply to the author's question about large fixture files.** Each call of the Read tool returns content up to a token limit, and Claude pages through a bigger text file with `offset` and `limit`. To use a different limit, set `CLAUDE_CODE_FILE_READ_MAX_OUTPUT_TOKENS`.